**Incident review (illustrative): an environment key sent to the wrong host**

*System:* a self-hosted Claude Managed Agents server at `https://cma.example.com`, with single sign-on through an OpenID Connect (OIDC) identity provider.

**What happened.** A developer had logged in with `cma-server-admin login`, which created the `ant` CLI profile `cma-server`. The next morning she opened a fresh terminal and ran an `ant beta:worker` command with `--profile cma-server`. The worker sent its environment key to `api.anthropic.com`.

**Cause.** `ANTHROPIC_BASE_URL` was unset in the new terminal. When the variable is missing, `ant` can send a request to `api.anthropic.com` even if the profile is passed or activated, and every key, secret, or other piece of data in the request travels with it. `ant beta:worker` commands in particular ignore `--profile`. A second route to the same result exists: after `ant auth logout`, other commands stop using the active profile.

**Remediation.** The team replaced the environment key, which is the required response whenever a worker has sent one to `api.anthropic.com`.

**Practices adopted.**

1. Each developer dedicates one terminal to the server and sets the variable to the URL that `login` used. Every new terminal needs the line again:

   ```bash
   export ANTHROPIC_BASE_URL=https://cma.example.com
   ```

2. In that terminal, `ant beta:worker` commands reach the server through the variable. Other `ant` commands take `--profile cma-server` to use the profile.
3. Claude Code and `docker compose` run in some other terminal, since both read `ANTHROPIC_BASE_URL` as well.
4. Anyone who uses Claude Code keeps a profile other than `cma-server` as the default. Otherwise Claude Code can send that person's token to the Claude API.